**Unlink endpoint `503`: comparing the two recovery routes**

`503` from `POST /v1/user_profiles/{id}/unlink` in Linked billing (Claude Platform OAuth, a Beta Service) can leave only some of your app's connections to the customer's profile ended. Two recoveries exist:

| Recovery | When it works | A connection the customer made since |
| --- | --- | --- |
| Revocation request to `auth.claude.com` for each `connection_id` stored before the failed call | At any time | Left alone |
| Repeating the unlink with backoff | Within a day of the first request | Ended as well |

After a day, a repeat can return `200` with an empty list, and it doesn't revoke what's left.